Claude Meetings, the Anthropic beta that adds Claude to video calls as a participant, changes how Claude uses the chat when outside guests are on a call. Claude posts its notice in the call's chat but doesn't reply there. What the guests say is included in the notes and the transcript.